Runners upload their training logs to a coaching app, which attaches the file to every request in the chat, even for messages like "Thanks!" or "What should I eat before a race?" The developer assumed those turns use no sandbox time because Claude runs nothing.

With the Claude API's code execution tool, that assumption is wrong. If a request includes files, execution time is billed whether or not the tool gets called, because the files are preloaded onto the container. Time-based billing has a 5-minute minimum and counts against the organization's 1,550 free monthly hours, then costs $0.05 USD per hour, per container.

The app can avoid this by including the log only in requests that need it analyzed. Time-based billing applies when the request has no `web_search_20260209` or `web_fetch_20260209` (or later). With one of those included, code execution adds no charge beyond tokens.